A wholesale distributor's accounting manager is looking at customers who are months late paying and a warehouse shelf of goods that nobody orders anymore. Two of the period-end adjustments listed in the financial-statements skill, part of the finance plugin in Anthropic's knowledge-work-plugins repository, apply. The bad debt provision adjusts the allowance for credit losses, and the skill names two inputs for it: aging analysis and historical loss rates. That allowance matters on the balance sheet because accounts receivable is shown net of it (ASC 326). Inventory adjustments record write-downs for stock that is obsolete, slow-moving or impaired. She updates the allowance from her aging report and past losses, then books a write-down for the unsold goods. The skill assists with workflows and does not provide financial advice.